Opening requests, short turns and stripped histories are the usual reasons that captured Claude API traffic tests nothing. An opening request has no prior assistant turn whose reasoning could come back. A brief turn may get a reply with no thinking block from a model that uses adaptive thinking. An application that removes thinking before each call sends none either. With no replayed block present, the preserved-thinking check, which matches earlier reasoning to its conversation on models such as Claude Fable 5.2, has nothing to verify.